Against an industry standard of 70%, one company reached 94% compliance rates while 75% of its transactions were automated, according to Anthropic's November 2025 article "Building AI agents for startups." Customer savings were put at $56.5M a year. Anthropic offered these numbers to argue that agents can keep standards high while speeding up execution, and the company behind them was Brex.